Adjusting stock, authorizing a purchase order and confirming tasks each have a dedicated tool when Claude works in AGRI, the cloud farm-management platform. Stock adjustments go through `agri_adjust_inventory`, purchase order authorization goes through `agri_authorize_purchase_order`, and task confirmation goes through `agri_confirm_tasks`. All three appear in the tool list of the agri-mcp.tcit.cl connector in the Claude marketplace.